A Claude Code session that hit a claude.ai usage limit began picking up again automatically at the moment of the reset, starting with version 2.1.234, released on August 17, 2026. To stop this automatic resumption, run `/config` in Claude Code and turn off the entry labeled "Continue automatically at usage limit".

```
/config
```